**I'm writing a request validator for our Claude message threads. Is there a simple rule for classifying parameters, including ones nobody mentions?**

Sort every field into one of three groups, which determine when it is sent and whether it can change on a message thread (beta, header `message-threads-2026-08-12`).

- **Create-only** fields, `system` and `tools`, go on the create request only.
- **Fixed** fields, such as `model`, `thinking`, and `tool_choice`, go on every request with the create request's values.
- **Free** fields can vary by turn: `max_tokens`, `stop_sequences`, `stream`, `metadata`, and `service_tier`.

For the unmentioned ones, the default is free: a field that the message threads documentation doesn't name can change from turn to turn. Named fields can carry rules of their own. `fallbacks`, for instance, must be on every request of a thread or on none.